**Q: I've shipped a few SDK integrations and upgrades always hurt. How should a Zoom Video SDK Flutter app be structured to keep it maintainable?**

The partner-built Zoom plugin, in Anthropic's knowledge-work-plugins repository, offers three pieces of design guidance in its video-sdk skill. First, keep event-to-state mapping centralized, so that the logic turning SDK events into app state lives in one place. Second, "Treat SDK enums/errors as versioned contracts." Third, isolate helper calls behind adapter methods, which the skill recommends specifically for easier upgrades. Helper calls are calls to the Flutter wrapper's domain helpers, which cover audio, video, chat, share, recording, live transcription, phone and subsession. The events to be mapped arrive through `ZoomVideoSdkEventListener` and `EventType` constants.